Claude-issued auth is the beta identity source in Enterprise-managed auth where Claude signs members in to a connector without needing an identity provider. It is offered on Team and Enterprise plans. For a connector that uses it, two things govern access decisions, scoping and the data the connector can reach: the organization's Claude settings and the permissions of the connected service.